**The IRSA token and what it is for**

IRSA, short for IAM roles for service accounts, injects a token into an EKS pod at the path held in `AWS_WEB_IDENTITY_TOKEN_FILE`. Its audience claim is `aud: sts.amazonaws.com`, and its job is AWS role assumption and AWS API calls. The Claude API Workload Identity Federation exchange is not one of its uses. For that exchange, the pod needs a separate token projected with `audience: https://api.anthropic.com` and mounted at a dedicated path of its own.